**Telling the triaging engineer what is done and what is unknown**

An engineer who picks up an automated finding needs to see what has already changed and what remains undecided. In the AI-native SDLC playbook's example, where a release removed a claim status panel's 60-second cache, the Claude monitoring agent reports running the pre-approved rollback-deploy runbook at 14:02, which showed the earlier version 8c41d07 live again at 14:04. It could not determine who wanted live status or whether a 60-second delay is too slow for them. Those two parts of its intent.md finding are headed "Action already taken" and "Open questions".